**Mock interview: moving a furniture photo app between Bedrock clients**

*Interviewer:* An app sends furniture photos to Claude through `AnthropicBedrock`. Describe that route.

*Candidate:* That client reaches Claude through Amazon Bedrock's `bedrock-runtime`, and it can use global or regional endpoints. Some features aren't supported on it. I'd find those, along with its model IDs, at `https://platform.claude.com/docs/en/build-with-claude/claude-on-amazon-bedrock-legacy.md`.

*Interviewer:* The team wants to switch to `AnthropicBedrockMantle`. What do you check?

*Candidate:* That is the client for Claude in Amazon Bedrock, where model IDs carry the `anthropic.` prefix, so I'd review every ID in the configuration. Next I'd read `https://platform.claude.com/docs/en/build-with-claude/claude-in-amazon-bedrock.md` for the auth paths, the regions and feature availability, and confirm that each feature the app uses is available.

*Interviewer:* Suppose some photo requests are rejected.

*Candidate:* I'd compare the files with the supported image formats and size limits at `https://platform.claude.com/docs/en/build-with-claude/vision.md`, which also covers resolution and token cost.

*Interviewer:* Product now wants assembly instructions in PDF as input. Does the Vision page answer that?

*Candidate:* PDFs are treated separately. Capabilities, limits and examples are at `https://platform.claude.com/docs/en/build-with-claude/pdf-support.md`.

*Interviewer:* Which general Claude API references would you keep open during the work?

*Candidate:* Three of them. `https://platform.claude.com/docs/en/api/errors.md` explains what each HTTP error code means and gives retry guidance. `https://platform.claude.com/docs/en/api/rate-limits.md` has the current limits, arranged by tier and model. And `https://platform.claude.com/docs/en/api/versioning.md` leads to the migration guide for each API version.